**Paging through a big project's attachments**

*I already page chats with `first_id` and `last_id`. Do I reuse those cursors for a project's attachment list in the Compliance API?*

No, this list uses an opaque page token instead. Start with a `GET` request:

```bash
curl --fail-with-body -sS -G \
  "https://api.anthropic.com/v1/compliance/apps/projects/{project_id}/attachments" \
  -H "x-api-key: $ANTHROPIC_COMPLIANCE_ACCESS_KEY" \
  -H "anthropic-version: 2026-10-21"
```

Take `next_page` from the response and send it as the `page` query parameter on the following request. Repeat until `has_more` is `false`. Don't stop at a short or empty page, because a page can hold fewer entries than `limit`, or none, while `has_more` is still `true`.

The key must be a Claude Enterprise Compliance Access Key with `read:compliance_user_data`. An Admin API key returns 403 Forbidden.